The Enterprise Admin Console lets admins turn on sign-in for Claude Code and for the Claude for Microsoft 365 add-ins, which cover Excel, PowerPoint, Word, and Outlook. It is the same console they use for Claude Desktop. The option, announced in beta on November 20, 2026, starts off: nobody can sign in to the organization from Claude Code or the add-in until an admin enables it.